**Letting Claude Code work in a second folder**

*My app and its shared library live in separate directories. Can one Claude Code session cover both? And can I write the path with `~` for my home folder?*

Yes. Claude Code 1.0.18 (June 9, 2025) added the `--add-dir` CLI argument, which specifies additional working directories when you launch:

```
claude --add-dir /path/to/shared-lib
```

Inside a session there is also the `/add-dir` slash command. Version 1.0.42, released July 3, 2025, gave that command tilde (`~`) expansion, so a home-relative path works there from 1.0.42 onward:

```
/add-dir ~/shared-lib
```